**Three calls that a grant finder can't postpone**

To speed up a grant-finding assistant for nonprofits, Ingrid wrote a wrapper meant to answer every tool call with "in progress" and report back later. The assistant uses a server tool, a funder database reached through the MCP connector, and a custom `score_eligibility` tool.

Async tools in the Claude API cover only the last of these. An async call gets a first `tool_result` with `"status": "running"` and a late result afterward, and it must target a custom tool that the request defines. Calls to server tools can't be async, and neither can calls to tools of the MCP connector.

One more exclusion affects her wrapper: a call to the wait tool, which Claude uses to wait for a running call's result, can't be async itself. Her wrapper should send running results for `score_eligibility` alone and answer `wait` calls with an ordinary result.